A rooftop equipment installer keeps losing bids to a two-word reply: "too expensive." His quotes show only materials and labor.

The proposal-builder skill in Anthropic's small-business plugin advises breaking a price into lines the customer recognizes as decisions, without itemizing down to fasteners. Its pricing method contrasts two layouts:

```
Good:
  Equipment — 5 rooftop units, installed          USD 14,800
  Electrical and controls                          USD 2,100
  Roof access allowance, lower unit                  USD 900
  Permit and inspection                              USD 850
                                                  ---
  Total                                            USD 18,650

Bad:
  Materials                                       USD 11,240
  Labor                                            USD 7,410
```

According to the method, a single number invites a single objection, while four lines invite a conversation about scope. The good version lets a customer cut the access allowance or supply their own permit. The bad version lets them only say "too expensive."